To keep requests small, a spreadsheet-cleanup agent occasionally rewrites its older history. The developer fears that each rewrite forces the agent's very long operating instructions to be processed again at full price.

The robust caching setup for agent loops on the Claude API uses two breakpoints. One explicit `cache_control` marker goes on the last block of the static system prefix. It gives the expensive shared part a guaranteed read point that survives whatever happens later in `messages`, and it also covers the tools, which render before `system`. A top-level `cache_control` field adds automatic caching, whose breakpoint follows the growing conversation tail.

```json
"cache_control": {"type": "ephemeral"},
"system": [
  {"type": "text", "text": "<operating instructions>", "cache_control": {"type": "ephemeral"}}
]
```

A history rewrite still invalidates the cache from the changed position onward, but the instructions remain readable. Include the top-level field only on models and platforms where automatic caching is available.